**Q: We pinned `ant` at 2.10.0 a while ago. Is that recent enough for Claude on both Microsoft Foundry and Amazon Bedrock?**

Only for Foundry. The Anthropic CLI (`ant`) needs 2.6.0 or later for Microsoft Foundry and 2.15.0 or later for Amazon Bedrock, so 2.10.0 clears the first minimum and misses the second. To select Foundry, set `ANTHROPIC_FOUNDRY_API_KEY` or `ANTHROPIC_FOUNDRY_AUTH_TOKEN`, or pass `--foundry-resource`. The variable `ANTHROPIC_FOUNDRY_RESOURCE` alone doesn't select it. After upgrading, select Bedrock with `ANTHROPIC_BEDROCK_REGION` or `--bedrock-region`. Credential resolution is first match wins and Foundry is checked before Bedrock, so a shell with both sets of settings goes to Foundry. An API key or any other earlier source takes precedence over both platforms.